**Connect workload wizard, Microsoft Entra tile: which Token issuer option?**

Choose the one that corresponds to the token version Microsoft Entra issues to your workload. In the Claude Console's **Connect workload** wizard, which sets up Workload Identity Federation for the Claude API, select **v1 (sts.windows.net)** in the **Token issuer** selector if Entra issues v1.0 tokens, and **v2.0 (login.microsoftonline.com)** if it issues v2.0 tokens. Decode a sample token and read the `ver` claim if you are unsure. The selector defaults to v1, so you need to change it when your audience app registration sets `api.requestedAccessTokenVersion: 2` and produces v2.0 tokens.